Each entry in the `prompts` array of a Model Context Protocol (MCP) `prompts/list` result describes one prompt template. It can carry `name`, `title`, `description`, `arguments` and `icons`. An argument has `name`, `description` and `required`, while an icon has `src`, `mimeType` and `sizes`. Specification version 2026-07-28 gives this example:

```json
{
  "name": "code_review",
  "title": "Request Code Review",
  "description": "Asks the LLM to analyze code quality and suggest improvements",
  "arguments": [
    {"name": "code", "description": "The code to review", "required": true}
  ],
  "icons": [
    {"src": "https://example.com/review-icon.svg", "mimeType": "image/svg+xml", "sizes": ["any"]}
  ]
}
```